**Options for registering tools inside an MCP App view?**

Need Claude to call into my MCP App's UI. Is there one API for this or several?

**Answer:** There are two, and both run in the script of the view (one rendered instance of your app's UI in Claude). They differ in who writes the input schema for the app tool, which is the tool Claude calls to change what's on screen:

* **Schema library:** call `app.registerTool` and describe the input with a library such as zod 4.2 or later. This function needs `@modelcontextprotocol/ext-apps` 1.7.0 or later.
* **Your own JSON Schema:** set the `onlisttools` handler to supply the tool definitions and the `oncalltool` handler to run the calls.

The same tool, for example an `add_item` tool for a shopping list, can be built either way. App tools aren't available in every organization or conversation.